A help-widget vendor serves hundreds of small businesses, each with its own instructions. To make every widget feel instant, a developer plans to send a preparatory call for each customer's prompt at deploy time, whether or not visitors show up.

On the Claude API this is speculative pre-warming of the prompt cache, using `max_tokens: 0` requests that write a prefix before real traffic. Warming many distinct prefixes this way is a case to skip: each one is a cache write at about 1.25× cost, and the total can exceed the value of the latency saved.

Two related cases also argue against it. A prefix that is small, or below the cacheable minimum, has a negligible cold-write penalty. A prefix that varies per request or per user leaves nothing shared to warm. The vendor's short or visitor-specific prompts fall under those cases as well.